**Zoho Analytics connector in the Claude marketplace: what tools come with it?**

Four tools are named under the "Tools" heading of the Zoho Analytics Cloud listing in the Claude marketplace:

- `ZohoMCP_executeTool`
- `ZohoMCP_getFeatures`
- `ZohoMCP_getSchema`
- `ZohoMCP_listTools`

All four names begin with the prefix `ZohoMCP_`. They belong to the Zoho Analytics MCP connector, which the listing describes as enabling AI assistants to interact with business data and analytics using natural language. The listing gives the tools by name only, without individual descriptions or parameters.